**Questions and answers about the launch-your-agent repository**

*Is launch-your-agent a timed workshop?*
No. The CLAUDE.md in Anthropic's anthropics/launch-your-agent repository calls this Claude Code skill general-purpose and says it is not a workshop. There is no clock or "hour" framing, and the agent being built on Claude Managed Agents (CMA) need not be a "recurring task".

*What organizes the work, then?*
Iteration does. The founder scopes a v0, launches and grades it, and adds upgrades as v1 and v2 by way of NEXT-DIRECTIONS.

*What is NEXT-DIRECTIONS?*
It is the file NEXT-DIRECTIONS.md. Whenever an idea doesn't belong in v0, the skill directs Claude to write it there in the moment, stating what it is, why it was deferred and how to build it. Each entry is slotted into a numbered version so the file reads as planned releases. Deferrals are always tagged not-possible, needs-credential or out-of-scope.

*Where are the skill's files?*
As of the repo map dated 2026-06-15, they were in `.claude/skills/launch-your-agent/`. SKILL.md defined 4 phases, and references/ held interview, cma-api, examples-bank, overview-template with overview.css, and the build-sheet example.

*Where were the platform's primitives documented?*
The same map listed `cma-primitives.md`, an inventory of CMA primitives and limits drawn from the live docs that included scheduled deployments.

*Does the skill rename primitives to sound friendlier?*
It keeps the real names: Outcome and not "definition of done", Deployment and not "schedule", along with Vault, Memory store and Evals. Each name gets a plain gloss on first use.